**`/reload-plugins` and claude.ai connectors**

`/reload-plugins` in Claude Code also reloads connectors, the MCP servers on your claude.ai account. After adding a connector, for instance with `claude mcp add --web`, run it in a session that is already open to load the connector's tools:

```text
/reload-plugins
```

Starting a new session does the same job. Afterward, run `/mcp` and look for the connector in the list to confirm it is there.